Every Terraform module at a beekeeping-supply shop must be easy to tear down and rebuild, so a developer routinely strips out deletion guards and forces permissions to be recreated when something looks stale. The next file in the queue is `customer-bucket-setup-gcs.tf`.

This file creates the Google Cloud Storage bucket, key, roles and grants for customer-owned storage, part of Enterprise Frontier Safeguards (beta) on Claude Platform, which holds a workspace's Sealed Safety Data in the shop's own cloud account. The routine can't be applied to it. Three actions are off limits:

- deleting `prevent_destroy` from the file
- running `terraform taint` on a grant
- running `terraform apply -replace=...` on a grant

Changing what the file created can lose data or end Anthropic's access to the bucket, so the guard stays in the file and the grants stay as the apply made them.